**Q: Honestly a bit nervous about going self-hosted. Will I need a new API key, and will I have to redo skills, MCP servers and memory?**

Most of your setup stays intact. Moving Claude Managed Agents (beta) from a cloud environment to a self-hosted sandbox, where tools run on your own infrastructure, preserves five things:

- the agent definition
- the credentials your application uses, whether an API key, AWS credentials, or Google Cloud credentials
- your skills
- your MCP servers
- your memory stores

The last item has an exception. On Claude Platform on AWS and Claude Models on Google Cloud (Anthropic managed), memory stores don't carry over, because only sessions in a cloud environment can use them on those platforms.